A team behind an IT helpdesk automation product has two codebases. One sends requests through the Messages API, and the other defines its agent in Managed Agents. They want the fast model in both to get planning help from a stronger model, and they assumed that one configuration could be copied across.

The feature is the advisor tool (beta, header `advisor-tool-2026-03-01`), which lets an executor model consult a higher-intelligence advisor model. It is switched on differently in each product.

In the Messages API, the developer adds a tool of type `advisor_20260301` to the request's `tools`:

```python
tools=[{"type": "advisor_20260301", "name": "advisor", "model": "claude-opus-5-6"}]
```

In Managed Agents, the developer sets `advisor` in the agent's `multiagent` block instead. That route has no `max_uses` or `max_tokens` options, so the call-count and output caps available on the Messages API tool do not carry over.